**We've been verified for Mythos and currently run Claude Mythos 5.1. Is there a separate upgrade walkthrough for Claude Mythos 5.2, or do the Fable instructions apply?**

You don't need a separate one. The Claude Fable 5.2 and Claude Mythos 5.2 migration guide handles both models as destinations. Its step-by-step instructions cover three starting points: Claude Fable 5.1, Claude Mythos 5.1, and Claude Opus models. Your move from Claude Mythos 5.1 to Claude Mythos 5.2 (`claude-mythos-5-2`) is therefore in it, and a team moving from a Claude Opus model to Claude Fable 5.2 would use the same guide. Claude Mythos 5.2 is available only to organizations verified through Anthropic's verification programs.